Looking at a trace from her furniture shop's assistant, a platform developer sees lookups sitting idle until the model has finished writing its whole reply. Eager tool dispatch removes that wait, as described in Anthropic's "A guide to the anatomy of effective commerce agents" (September 2, 2026). Tool arguments stream out of the model like any other tokens. The harness, the code that runs the agent's tool calls, can therefore execute each call as its arguments complete, while the model is still streaming other parallel tools or content blocks.

The authors saw this take multi-second gaps down to a few hundred milliseconds, and the Claude Agent SDK does it by default. For maximum latency gains, the developer should also prompt the model to emit its slowest call first.